An old laptop in the office of a community theatre wakes up each morning and kicks off a Claude agent that drafts a ticket-sales digest. The volunteer who maintains it wants the recurring job off that machine and described in the repository, beside the agent.

Scheduled deployments, part of Claude Managed Agents, fit this need. They are configured through deployment fields, and deployments are among the resource types that `ant apply` can declare as files, along with agents, environments, skills, memory stores and vaults. With `ant` CLI 1.30.0 or later, the volunteer describes the deployment in a file, runs the command from the repository root, and approves the plan:

```bash
ant apply .
```

She then commits `claude-lock.json`. In CI, if a run's lockfile never reaches the default branch, the next run creates the new resources again, scheduled deployments included, or refuses to apply if the first run also updated a resource.